# On-demand loading and saved state in the clinical-trial-protocol skill

The clinical-trial-protocol skill, part of the anthropics/healthcare GitHub repository, divides protocol writing into numbered steps. Each step's instructions live in a separate subskill file, and each step's results go into waypoint files in the `waypoints/` directory. Two design rules govern how these files are used.

The first rule is lazy loading. Claude is told to open a subskill file only when its step is about to execute, never in advance or "to prepare". For instance, `references/01-research-protocols.md` is read at the moment Step 1 needs to run. The skill explains that pre-reading all subskills wastes context and memory. Steps also run one after another and not in parallel, and the protocol development steps, 2, 3 and 4, go in that order.

The second rule is that state is recorded continuously. Once a step ends, Claude updates `waypoints/intervention_metadata.json` and tells the user where things stand with an indicator such as "Progress: 3/6 steps complete" or, for research, "Progress: 2/2 research steps complete".

Recorded state makes resumption possible. Full Protocol Mode (option 2) executes Steps 0-5 sequentially until complete, and it first looks for waypoints: with them it continues from the last completed step, and without them it begins at Step 0. The same mechanism covers a user who interrupts a session. Because progress sits in the waypoint files, restarting the skill lets the workflow recognize finished steps and move to the next one.